**Hackathon retrospective: a book-club app for macOS 27**

*What we set out to build.* A Swift app for the macOS 27 beta that discusses novels with Claude. We used Claude for Foundation Models, the package that plugs Claude into Apple's Foundation Models framework. It runs on the Messages API of the Claude API and is in beta for all models, so we accepted that APIs might change under us.

*What worked.* Conversation through `LanguageModelSession`, with `respond(to:)` and `streamResponse(to:)`, covered the core of the app.

*What we cut.* Three planned features assumed capabilities that the package does not offer, in each case because Apple's provider protocol has no representation for them:

1. We wanted to upload each novel through the Files API. The package gives no access to the Files API.
2. We wanted a meter that showed a chapter's size in tokens before sending it. Token counting is not available through the package.
3. We wanted to summarize every chapter of every book as one overnight job. Batch processing is also absent.

*What we nearly got wrong.* One teammate began drafting a pull request against the `ClaudeForFoundationModels` repository to add token counting. External pull requests are not being accepted during the beta period, and the gap follows from Apple's protocol. The repository's GitHub issue tracker is open for bug reports, which is where a defect in the package belongs.

*Next time.* We will check each planned feature against what the provider protocol can express before assigning it. The package is not a general-purpose Messages API client; direct access to that API in another language comes from the Client SDKs.